**I assumed Claude Code checks on my long background job every 30 minutes during a `/goal`, but the second check took an hour. Why?**

Thirty minutes is only the default first interval. Check-ins, in which Claude Code asks Claude to review background work that is holding up a `/goal`, back off over time. After the first one, the wait doubles before each later check-in, with a ceiling of four times the first interval. On the default, the first is due at 30 minutes, the second comes 1 hour after that, and the rest come every 2 hours.

Check-ins need Claude Code v2.1.234 or later. Before v2.1.239, the backoff applied only to check-ins delivered while the session was idle.